Halfway through a lesson, a language-tutoring app needs Claude to stop explaining grammar and start quizzing the student. The developer does this by rewriting the `system` field of the Claude API request, and the reply right after each switch is slow to begin.

Rewriting `system` edits something already sent, and such an edit can restart the prompt cache, the stored prefix that lets the model skip reprocessing the conversation so far. The Claude API has an append-only form for this job: the mid-conversation system message. The new instruction is added at the current point in the conversation, and everything before it stays unchanged.

For the tutor, the `system` field keeps its original text for the whole lesson, and the quiz instructions are appended as a mid-conversation system message when the quiz starts. The developer should check the feature's current availability and request shape before building it, then confirm cache reads in the usage data.